To find out what a skill in Claude does, when you uploaded or enabled it, or whether Claude can currently use it, there is one place to look. Both kinds of skill appear there: your uploaded custom skills and the ones created, tested, and maintained by Anthropic. Switching a skill off beside its entry makes it unavailable to Claude, and switching it on restores it. That place is your skills list.